**What order should my daily Security posture reconciliation job run in?**

*I store Compliance API attestation activities in a SIEM and want to compare them with live results.*

Wait until the day's daily re-read of the Activity Feed has finished, so late activities are already stored. Then:

1. Call List organizations to get each linked organization's `uuid`.
2. Call the Security posture endpoint once per organization.
3. Apply the set-aside rules, which remove activities and entries that can't be compared.
4. Group the remaining stored attestation activities by security control and pick the newest by `created_at`, which gives one activity per control or none.
5. Find each remaining control's row in the decision table. A control fits exactly one row, and the verdict is Match, Expected, or Look into.